**Troubleshooting: Managed Agents sessions work, but dream endpoints are not accessible**

*Symptom.* An integration that builds its own HTTP requests to the Claude API creates Claude Managed Agents sessions without trouble, yet it has no access to the dream endpoints. Dreams are the research preview jobs that rebuild an agent's memory store from an existing store and past session transcripts.

*First thing to check.* Look at the beta header on the dream request. Beta headers open up experimental features and new model capabilities before they join the standard API, and two are listed as required for dreams: `managed-agents-2026-04-01` and `dreaming-2026-04-21`. Sending only `managed-agents-2026-04-01` does not grant access to dreams. Dream endpoints require `dreaming-2026-04-21`.

*Why the session calls succeeded.* A dreaming workflow touches three kinds of resource, and each has its own header:

| Call type | Beta header |
| --- | --- |
| Dream endpoints | `dreaming-2026-04-21` |
| Session calls | `managed-agents-2026-04-01` |
| Memory store calls | `agent-memory-2026-07-22` |

A client that stamps `managed-agents-2026-04-01` alone on every request has the right value for sessions and lacks the one that dreams need.

*Fix.* Add `dreaming-2026-04-21` to the dream requests, and check that memory store requests carry `agent-memory-2026-07-22`. Alternatively, make the calls through the SDK, which sets the right header on each call. A Python call such as `client.beta.dreams.list(limit=20)`, which lists dreams in the workspace, needs no header handling in application code.

*Also confirm.* Because dreams are in research preview, access is requested at https://claude.com/form/claude-managed-agents.